Which questions in a customer community are still unanswered, where its content has gaps and how engagement is trending are things a user can ask Claude about in natural language, according to a Claude marketplace listing. The listing making this claim is Gainsight (Customer Communities), and it credits these abilities to the Gainsight Community MCP, the link between a Customer Community and Claude.